**Q: What create and delete tools does the iubenda plugin for Claude expose? Exact names, please.**

The plugin "iubenda: Privacy policy & cookie banner" has five create tools and five delete tools, and they pair up by name:

- `create_site` and `delete_site`
- `create_privacy_cookie_policy` and `delete_privacy_cookie_policy`
- `create_terms_conditions` and `delete_terms_conditions`
- `create_cookie_solution` and `delete_cookie_solution`
- `create_site_pcp_service` and `delete_site_pcp_service`

Every create tool has a delete tool with the same suffix. On the deleting side, the plugin's Claude marketplace listing says that Claude asks before anything final or permanent, and it gives deleting a site as one example.